**One row per member in a preferences table**

A table that needs a row for each current member of a Claude Enterprise organization cannot be filled from the default preferences list, which skips people with nothing set and people whose instructions are withheld. Both groups can be brought in, with `null` in place of the missing text, by adding `include_unset=true` to the Claude Compliance API's beta `user_preferences` request. When only certain rows need refreshing, name those people, 10 at most, in `user_ids[]`; that filter applies with or without the flag.